Chase Adams, VP of AI Engineering at Rocket Money, said in a Q&A with Anthropic that the best use of AI is "carving out the small things you carry in your head and shouldn't have to." His example was remembering that three birthdays land in one month and that a budget should flex for it. In his view, people handle such things mentally, handle them badly, and get stressed by them. He said Rowan, Rocket Money's financial assistant built on Claude, can take them off users' plates.